A developer of a multi-turn penetration-testing training chat asks for a backup model only on the opening message and drops that setting from follow-ups. In conversations where the first model has already refused once, she wants to stop paying it for tries that will probably be refused again.

The fix is to keep the `fallbacks` field on later turns. That field belongs to server-side fallback, the beta Claude API feature (header `server-side-fallback-2026-07-01`) that retries a refused request on another model. With `fallbacks` still present, sticky routing skips the first model, so she doesn't pay for an attempt that is likely to be declined. An attempt skipped this way is not billed.

This matters because declined attempts can cost money: one that declines partway through its output is billed. One detail for her estimates is that a turn served by sticky routing receives no fallback credit.